A freelance consultant is about to add a marketing agent to Claude for a bakery client. He wonders how it would know which business it represents and which ad and social accounts it can use.

With Helena by Enrich Labs, the answer lies in the Enrich Labs account. The plugin's listing states that Helena "works with the brand and integrations already connected to your Enrich Labs account." The brand is the business being marketed, and the integrations are the links to outside services.

The word "already" matters for his setup. The bakery's brand and the integrations he wants Helena to use should be connected in Enrich Labs first. Helena, an autonomous AI marketing agent, then plans and executes growth marketing across those connected channels from a single chat in Claude.